**Bedrock + Claude Managed Agents: I know search is out. Can the agent at least open a link I hand it with the fetch tool?**

No. `web_fetch`, the built-in tool that retrieves content from a URL, is unavailable on Amazon Bedrock, exactly like `web_search`. Both web tools in the agent toolset are missing there, whichever model the agent runs on.

The AWS alternative you may have seen, AWS's Web Search Tool through Amazon Bedrock AgentCore Gateway, is offered for web search. If the built-in `web_fetch` is what your agent depends on, it is available through the Managed Agents API on the Claude API and on Claude Platform on AWS. Managed Agents is in beta on all three platforms.